"Building with the Claude API", a Claude Academy course, ends its teaching with two modules. "Anthropic apps - Claude Code and computer use" includes lessons on Claude Code setup, Claude Code in action and enhancements with MCP (Model Context Protocol) servers. "Agents and workflows" follows, covering parallelization workflows, chaining workflows, routing workflows, agents and tools, environment inspection, and workflows versus agents. That second module has its own quiz before the course's final assessment.